**PreCompact and PostCompact**

PreCompact and PostCompact are Claude Code hook events that fire before and after compaction, the step in which Claude compacts a long conversation and drops a lot of detail. Despite its name, PostCompact is the wrong choice for re-injecting context afterward. A SessionStart hook with the `compact` matcher does that job, because its output gets back into the conversation. This example lists uncommitted changes after compaction:

```json
{
  "hooks": {
    "SessionStart": [
      {
        "matcher": "compact",
        "hooks": [{ "type": "command", "command": "git status --short" }]
      }
    ]
  }
}
```